**A full inventory before rollout**

Marcus, an IT lead, keeps a spreadsheet of every integration his team adds to Claude. For each one he records the exact names of the tools it brings. The finance team has asked for the company's spend platform, Ramp, so he needs that row filled in.

The Ramp listing in the Claude marketplace names 17 tools. In the listing's order, they are:

```
execute_query
clear_table
load_spend_export
load_spend_exports
load_purchase_orders
load_cards
load_limits
load_entities
load_departments
load_users
load_memos
load_locations
load_spend_programs
load_vendors
get_ramp_categories
submit_feedback
get_current_user
```

Marcus copies all 17 into his sheet. Two names are easy to confuse: `load_spend_export` and `load_spend_exports` are separate entries, one singular and one plural, and both count toward the total.